**Telling a `401` from a `403` when testing an MCP server**

You can learn how a protected Model Context Protocol (MCP) server responds to a freshly issued token by presenting it directly and reading the status line:

```bash
curl -i -X POST http://localhost:3000/mcp -H "Content-Type: application/json" -H "Authorization: Bearer <token>"
```

This step is needed when the login itself worked but the server turned the token down, because the MCP Inspector's command reports both a `401` and a `403` with one message. That message is `auth_required`.